When a Model Context Protocol (MCP) client opens a long-lived notification channel under protocol version 2026-07-28, it has to send request metadata and say which notifications it wants. The metadata goes in `_meta`, typed as `RequestMetaObject`, and the opt-in choices go in `notifications`, typed as `SubscriptionFilter`. Neither may be omitted. Together they form `SubscriptionsListenRequestParams`, the params of the `subscriptions/listen` method.

```json
"params": {
  "_meta": {
    "io.modelcontextprotocol/protocolVersion": "2026-07-28",
    "io.modelcontextprotocol/clientInfo": {
      "name": "ExampleClient",
      "version": "1.0.0"
    },
    "io.modelcontextprotocol/clientCapabilities": {}
  },
  "notifications": {
    "toolsListChanged": true
  }
}
```